Porting a grant-proposal writer from Anthropic's hosted Managed Agents service to a self-hosted Claude Managed Agents server, a developer hits a `400` error. It comes from the step that asks for drafts to be checked against a scoring checklist.

That step uses outcomes, where a grader checks the work against a rubric. Outcomes aren't available on a self-hosted server, and a `user.define_outcome` event gets a `400` error. He describes the task in a `user.message` event instead, here with the Python SDK:

```python
import os

from anthropic import Anthropic

client = Anthropic()

client.beta.sessions.events.send(
    os.environ["SESSION_ID"],
    events=[
        {
            "type": "user.message",
            "content": [
                {"type": "text", "text": "Draft the proposal with a budget and a timeline."}
            ],
        },
    ],
)
```

`ANTHROPIC_BASE_URL` and `ANTHROPIC_API_KEY` must point at his server.